# Flashcards: four details to memorize about Managed Agents outcomes

Outcomes are a beta feature of Claude Managed Agents. A session receives a description of the desired result and a rubric, and the agent iterates on feedback from a grader. Cover each answer and recall it before reading.

**Card 1. Name the platforms with listed support for outcomes, and say how their support differs.**
They are the Claude API, Claude Platform on AWS and Claude Models on Google Cloud (Anthropic managed). Their support does not differ: a single shared entry gives the Managed Agents API, beta, all models.

**Card 2. Which endpoints do the Managed Agents data handling terms name?**
The terms name `/v1/agents`, `/v1/sessions` and `/v1/environments`. None of the three is HIPAA eligible. They are not eligible for zero data retention (ZDR) either, with one carve-out: self-hosted Managed Agents under Legacy ZDR does qualify for ZDR.

**Card 3. How far does the HIPAA status extend?**
It reaches every Managed Agents sub-feature. Outcomes are marked "Not eligible", so work that requires HIPAA eligibility cannot be built on them, and no sibling sub-feature has a different status.

**Card 4. A session must act with one particular user's credentials. Which feature applies, and at what moment?**
Vaults apply. They are the Managed Agents feature for authenticating with per-user credentials, and the developer registers those credentials when creating sessions.

**Combined check.** Does pairing vaults with an outcome on Claude Platform on AWS alter the HIPAA answer? It does not, because vaults and outcomes are both Managed Agents sub-features and share the "Not eligible" status.